**Q: After adding `wait_20261101` to `tools`, I expected Anthropic's servers to pause for `timeout_seconds` and then carry on. My request came straight back instead. Bug?**

That's the intended behavior of async tools on the Claude Messages API. Claude calls the wait tool like any tool that your application runs, so the response returns with a `stop_reason` of `tool_use` and a block like this:

```json
{ "type": "tool_use", "id": "toolu_02", "name": "wait", "input": { "timeout_seconds": 120 } }
```

`timeout_seconds` is an optional input. Claude sets it to limit that one wait, and the API doesn't act on it. The waiting happens on your side: your application keeps track of the running calls, applies the time limit, and answers `toolu_02` with an ordinary `tool_result` block in the next `user` message.